**What a good skill `description` contains**

A `description` in an Agent Skill's SKILL.md frontmatter works well when it is explicit and answers two questions. The first is what the skill does. The second is when Claude should use it. Vague wording fails on both counts: a person told "your job is to help with docs" would not know what to do, and that instruction leaves Claude in Claude Code equally unsure.